The Usage page in the Claude Console gained finer reporting on May 22, 2025. Anthropic added minute-level and hour-level granularity to the page, so usage could be viewed by the minute or by the hour. The same update put 429 error rates on the Usage page as well.